**Writing a Windows, macOS or Linux path to an MCP server binary**

On Windows, a path to a compiled Model Context Protocol (MCP) server written in JSON needs its backslashes doubled (`\\`) or replaced by forward slashes (`/`), and it has to end in `.exe`, as in `C:\\ABSOLUTE\\PATH\\TO\\PARENT\\FOLDER\\weather\\target\\release\\weather.exe`. On every platform the path is absolute. To find it, go to the project directory and run `cd` in Windows Command Prompt or `pwd` on macOS and Linux. These rules govern the `command` field of a server entry in `claude_desktop_config.json`, the Claude for Desktop configuration file.